Rafael's dashboard client keeps two update streams open to his Model Context Protocol (MCP) server. When an update arrives, the client guesses from the content which stream it belongs to, and sometimes guesses wrong.

In MCP 2026-07-28, no guess is needed. A server MUST put the key `"io.modelcontextprotocol/subscriptionId"` in the `_meta` (metadata) field of every notification it delivers over a `subscriptions/listen` stream. The value is the JSON-RPC ID of the `subscriptions/listen` request that opened that stream. If Rafael's client opened one with ID `42`, the notifications on it carry these params:

```json
{ "_meta": { "io.modelcontextprotocol/subscriptionId": 42 } }
```

He updates the server to set the key and has the client match it against the IDs it sent. The client still has to handle notifications without the key, because it is absent from those not delivered through a subscription stream, such as progress notifications for an in-flight request.